A Go variable that holds a page of beta organization analytics needs a different type depending on which resource under `client.Beta.Organization.Analytics` produced it. In anthropic-sdk-go, the Anthropic Go SDK, listing Connectors, Plugins, Skills, Artifacts, Summaries, Users, Projects or Apps.Chat.Projects yields a `*pagination.PageCursor[...]`. Listing the usage and cost resources CostReport, UserUsageReport, UsageReport, Cost or Usage yields a `*pagination.ReportPageCursor[...]` instead.

```go
// Result of client.Beta.Organization.Analytics.Plugins.List
var plugins *pagination.PageCursor[anthropic.BetaAnalyticsPluginActivity]

// Result of client.Beta.Organization.Analytics.Cost.List
var costs *pagination.ReportPageCursor[anthropic.BetaAnalyticsCostItem]
```